**Q: I'm fairly new to AWS and want to get the Canopy demo app from riv2025-long-horizon-coding-agent-demo running. What order do the deployment commands go in?**

The CLAUDE.md in that archived Anthropic repository puts infrastructure first, then the Docker image, then the runtime:

```bash
make deploy-infra
make show-config
aws ecr get-login-password --region us-east-1 | docker login --username AWS --password-stdin <ECR_URI>
docker build --platform linux/arm64 -t <ECR_URI>:latest .
docker push <ECR_URI>:latest
make update-runtime-env
make get-runtime
make reset
```

`make show-config` gives you the ECR URI that replaces `<ECR_URI>` in the Docker commands. The login targets us-east-1, and the image is built for `linux/arm64`. Repeat `make get-runtime` until it shows `"status": "READY"`, and then run `make reset` to reset state. The repository is unmaintained, and its README advises reviewing the IAM policies, command allowlist and test-verification gates before deploying to an account with real workloads or data.